Letting Claude read the browser console while taking navigation away is a single change made when the driver is constructed. It assumes that your driver class for the beta browser toolset, called `MyBrowser` below, implements `read_console`. Only the two altered members (browser operations) are named, and the rest stay out of the setting. In Anthropic's TypeScript SDK:

```typescript
const browser = new MyBrowser(backend, {
  configs: { read_console: { enabled: true }, navigate: { enabled: false } }
});
```

Python passes the equivalent as a keyword argument to the driver's constructor: `configs={"read_console": {"enabled": True}, "navigate": {"enabled": False}}`. In both languages the option is named `configs`.